# Rolling a plugin out to a whole company

Gareth runs IT for an accounting firm on Claude's Enterprise plan. The finance team built a plugin for expense filing, and he is tired of walking each employee through installing it by hand.

On Team and Enterprise plans, plugins can be managed for the organization. An Owner has two options: make the plugin available so members can add it, or have it installed by default for members. For a tool everyone needs, installing by default fits; for one that only some departments want, making it available is enough.

The action belongs to the Owner role, so Gareth needs that role or must ask someone who has it. If the plugin bundles a remote MCP connector, an Owner also adds that connector for the organization, and each member connects with their own account.